**Q: Designing our database tables to track Managed Agents memory objects. What's the hierarchy, and what does each thing belong to?**

Memory in Claude Managed Agents (public beta, header `agent-memory-2026-07-22`) has three levels, each with its own ID prefix and scope:

| Object | ID prefix | Scope |
| --- | --- | --- |
| Memory store | `memstore_...` | Workspace |
| Memory | `mem_...` | Store |
| Memory version | `memver_...` | Memory |

The memory store sits at the top and is the object you attach to sessions via `resources[]`. A memory is one text file within a store, addressed by `path`. A memory version is an immutable snapshot of one memory, produced on each mutation. The store's scope is the workspace, not a session, and its contents persist across sessions.